Overnight batch jobs write short blurbs for a library catalog, and the engineer wants to match each traced request to its catalog entry. The export is set to include conversation text, yet no text arrives from the Claude API and the ID he gave each batch request is absent.

One cause to check is whether his organization has a HIPAA or FERPA data-handling restriction with Anthropic. Under such a restriction, an OpenTelemetry destination exports only metadata regardless of its content mode, so choosing Full content (the mode that adds prompts and responses) changes nothing. These destinations also leave out `user.id`, the `custom_id` of batch requests, and refusal categories.

The restriction covers what destinations export. Spans (the steps of a trace) that the Anthropic SDK emits from his application aren't affected.